A code generator or documentation generator that parses the Model Context Protocol (MCP) specification can be affected by a change even when no protocol message changes. When request payloads are decoupled from RPC method definitions, such a tool finds a reference to a named schema, for example `params: CallToolRequestParams` in `CallToolRequest`, where an inline structure used to be. The JSON sent between clients and servers is identical before and after. Specification-parsing tools, together with developers who read the specification, bear the primary impact of this decoupling, which was introduced by the MCP proposal SEP-1319 (created 2025-08-08).